`delete` is an optional method of a Claude Agent SDK `SessionStore`, and `deleteSession({ sessionStore })` is what calls it. When it receives the main key, meaning a `SessionKey` with no `subpath`, it must cascade to all subkeys of that session. It must also remove the session's summary entry, so that the deleted session no longer shows up in `listSessionSummaries`. A store that leaves `delete` undefined turns deletion into a no-op, which suits append-only backends. The TypeScript signature is:

```typescript
delete?(key: SessionKey): Promise<void>;
```